A 34% increase in quality rating is one of the headline results in Anthropic's SK Telecom case study. The figure measures how human customer service agents rated the responses of a large language model (LLM) during in-call assistance, where agents receive real-time answers and document search. The case study lists the gain among the results the Korean company achieved with Claude in Amazon Bedrock.